**`domain_limit_exceeded` in the Claude Tag API**

`domain_limit_exceeded` means a Bundle is at its limit for domain entries, the entries that allow or block hosts. The Claude Tag API, in beta and available only to Claude Enterprise organizations, returns it with status `400`:

```text
the bundle holds as many Bundle Domains as it can
```

One fix is to delete an entry first. Another is to add the host to an existing entry that has the action, ports, methods, and paths that you want.